**Installing the Anthropic C# SDK and its .NET requirement**

*What's the package name for Claude in C#, and what .NET target do I need?*

The package is called `Anthropic`, and it is published on NuGet, the .NET package registry. Add it to your project from the command line:

```bash
dotnet add package Anthropic
```

That installs the Anthropic C# SDK, the library for calling the Claude API from C# code. Its platform requirement is .NET Standard 2.0 or later, so check that your project's target framework supports that before adding the reference. The package is Anthropic's official SDK as of version 10+.